Claude Opus 5.5 (`claude-opus-5-5`) is a starting model whose thinking and tool choice settings carry over to Claude Opus 5.6 in Messages API code. Prices are identical on the two models. Before switching, a developer checks two things: the data retention requirement of Claude Opus 5.6, and whether the application edits earlier conversation turns. The second matters because Claude Opus 5.6 expects earlier turns to stay unchanged when thinking blocks are sent back.